**Worked example: what reaches the daily brief**

The daily-brief quickstart in Anthropic's `claude-quickstarts` repository is a scheduled agent that posts a weekday brief to Slack. Consider a hypothetical morning under the rules of its example preferences file, `preferences.example.md`. The agent reads the Slack channels listed by ID under Sources, each of which must have the bot as a member, and the GitHub repository listed there. It finds five things:

- An open pull request on which the reader is a requested reviewer. Sources covers open pull requests where the reader is a requested reviewer or the author, and the GitHub login under Reader identifies that person. A waiting review is something the reader acts on, so this qualifies.
- A dependabot pull request. Exclusions says to skip these.
- A message posted by a bot. Exclusions drops bot messages too.
- A question in a thread where the reader already replied. The Slack user ID under Reader lets the agent recognize the reply, and Exclusions skips anything in such a thread.
- A colleague reporting that they are blocked. Reader names people who are blocked, alongside incidents and their follow-ups and reviews and decisions waiting on the reader, so this qualifies.

Two items remain, and two short rules govern how they are written:

```markdown
## Length

- At most 8 lines. A count is never an item.

## Mentions

- Mention no one. Write names as plain text.
```

The brief stays within 8 lines. A tally of open pull requests could not stand as an item, and the blocked colleague's name appears as plain text without a Slack mention.